Multi-image Canva social templates, such as Instagram carousels and product grids, can have 3+ image slots, according to the gotchas file of the social-content-engine skill in Anthropic's small-business plugin. The file says that any slot left unfilled silently renders Canva's stock landscape graphic, generic clouds and green hills, where a product photo should be. The design looks "complete" until the owner opens it. The warning applies only to social templates with multiple image slots, because email rows skip Canva entirely in this skill.